**Forgetting `marketplace.json` in the upload**

Send a marketplace archive that lacks `marketplace.json` to the Plugins API for Claude Enterprise, and no HTTP error comes back. The request succeeds and the report shows `valid: false`. The same happens with a repository or archive that cannot be read at all. Because the file that declares the plugins was unreadable, `total_plugin_count` is `0`. A malformed or over-limit `marketplace.json` likewise stops validation. In all of these cases the explanation is in `manifest_error` and `manifest_error_code`.